Every async test in Anthropic's computer use demo can be skipped silently by `pytest` because of one setting in the shell. Adding `-p pytest_asyncio` to the command fixes the problem, and removing the setting from the environment fixes it too. The warning comes from the `verify` skill in the computer-use-demo directory of the claude-quickstarts repository, and the variable responsible is `PYTEST_DISABLE_PLUGIN_AUTOLOAD`.